"Model IDs and versioning" is the Claude Platform page that explains how three things work: model IDs, aliases, and pinned snapshots. Its address is https://platform.claude.com/docs/en/about-claude/models/model-ids-and-versions. A model ID is the string that identifies a Claude model on a given platform, and it can differ between platforms. Claude Sonnet 5, for instance, is `claude-sonnet-5` on the Claude API and `anthropic.claude-sonnet-5` on Amazon Bedrock.